A junior associate is handed a brand-new dispute on Friday afternoon and told to outline the proof by Monday, though nobody has opened the file formally. If she runs the `/claim-chart` skill from Anthropic's claude-for-legal repository, she meets a conflicts gate that the skill calls unbypassable. Before building a chart, Claude is told to look for the matter slug, the matter's short identifier, in this log:

`~/.claude/plugins/config/claude-for-legal/litigation-legal/matters/_log.yaml`

When the matter is missing, Claude is to refuse and route her to `/litigation-legal:matter-intake`. The scripted reply says in part: "I won't build a claim chart on a matter that hasn't been intaken — the conflicts check is the gate." Intake comes first because it is the step that runs the conflicts check and writes the log row that `/claim-chart` reads.